**Q: What does `tool_choice` have to do with where the commerce-agents reference agents put their conversation cache marker?**

According to the `commerce-prompt-caching` skill in anthropics/commerce-agents, `tool_choice` keys the messages span of the cache. An entry written under a different `tool_choice` is one that no `auto` round reads.

For that reason the reference agents skip the rolling marker (the breakpoint on the newest persisted message) on the capped last round, whose `tool_choice` is `none`. On an earlier model, one before 5.5, they also skip it on a first round forced by a grounding rule. Only the messages span is affected: the system and tool spans still hit the cache on those rounds.